The inventory-planner skill in Anthropic's small-business plugin assigns one of five order statuses based on days of cover, the number of days that stock on hand and on order will last. Cover below the lead time is "Too late": ordering now shortens the stockout gap but does not close it. Cover below lead time plus the safety buffer is "Order now". Under 45 days is "Order soon", to be put on the next cycle. From 45 to 120 days is "Fine", with no action. Over 120 days is "Overstock", which is not a reorder and points to the slow-mover list.